A retailer's product-description generator runs on Google Cloud and reaches Claude through Claude Models on Google Cloud (Anthropic managed). Its developer has heard of a way to trade a cloud identity token for an Anthropic token and starts planning Claude Console setup for it.

That setup, Workload Identity Federation, is meant for workloads that call the Claude API directly. A request sent to a cloud platform's own endpoint authenticates with that platform's credentials. For Claude Models on Google Cloud (Anthropic managed), this means Google Cloud credentials, so the generator keeps using those.

The deciding question is which endpoint receives the request, not where the code is hosted. If the same team ran another service on Google Cloud that called the Claude API directly, federation would fit it, since Google Cloud is one of the identity providers whose JWTs can be exchanged.